The shared proxy at a chain of escape rooms rewrites request headers for every application, and it drops `User-Agent` along the way. The developer of the puzzle-reset agent assumes its model calls now look like any other traffic once they arrive.

For self-hosted Claude Managed Agents, that assumption misses a second marker. Besides the `User-Agent` header that names the server software and version, model calls can carry the label `cma-server` in the request body, as `metadata.user_id`. Where a call reaches Anthropic, Anthropic can use that label to count usage of self-hosted Managed Agents, even if a proxy removed the header.

The label is the same on every server, so it doesn't identify the deployment, its users, or its sessions. It can also travel further than the first hop: if a model gateway or proxy passes a call on to another provider, `metadata.user_id` can go with it.